**`/code-review ultra` refused with "Diff is too large for ultrareview". Did I just burn one of my free runs?**

No. A refused review neither uses a free run nor bills usage credits. Ultrareview is the Claude Code review that runs in a cloud session, started with `/code-review ultra` or the `claude ultrareview` subcommand. Both check size first and refuse before the cloud session starts if the diff between your branch and the base branch is over the ultrareview limits. That diff counts uncommitted and staged changes as well as commits, so work you haven't committed yet can push you over.